`fetch` and `fetchOptions` are the two controls over HTTP in the Anthropic TypeScript SDK. The first swaps the function that makes requests. You pass yours to the client or assign it to `globalThis.fetch`; by default, the SDK requires a global `fetch` to be defined. The second leaves the function alone and supplies `RequestInit` options.

```typescript
import fetch from "my-fetch";

// Replace the function
const clientA = new Anthropic({ fetch });

// Keep the function, add options
const clientB = new Anthropic({
  fetchOptions: {
    // `RequestInit` options
  }
});
```